A ticketing firm for sports stadiums already buys its AI through Microsoft Foundry and wants Claude to call its in-house seat-map function. The lead engineer has sketched the project around Managed Agents and checks availability before writing code.

Custom tools, the functions a developer defines for Claude, are available on every Claude model. Through the Messages API they work on seven platforms: the Claude API, Amazon Bedrock, Amazon Bedrock (bedrock-runtime), Claude Platform on AWS, Claude Models on Google Cloud (Anthropic managed), Claude Models on Google Cloud (Google managed) and Microsoft Foundry.

For Managed Agents the list is shorter: the Claude API, Amazon Bedrock, Claude Platform on AWS and Claude Models on Google Cloud (Anthropic managed). Microsoft Foundry isn't on it, nor are the bedrock-runtime and Google-managed options. Staying on Foundry means defining the seat-map function in a Messages API request's `tools` and returning `tool_result` blocks.